**I already have an Admin API key for our Anthropic organization. I assume that's enough to call the federation rule endpoints in the Claude API?**

No, an Admin API key won't work there. Every beta federation rule endpoint in the Claude API under `/v1/organizations/federation_rules` requires an OAuth access token with the `org:admin` scope, and Admin API keys are not accepted. This applies across the whole set: creating, listing, getting, updating and archiving rules, as well as adding, listing and removing a rule's workspaces. Even read-only calls such as `GET /v1/organizations/federation_rules` need the OAuth token. You can obtain one with `ant auth login --scope org:admin` or through a workload identity federation rule.